A startup's recruiter has been told to draft a hiring plan, and the board assumes that any serious AI product needs many machine learning specialists. She asks whether a comparable company chose differently.

Gamma, an AI-powered presentation platform, did. Anthropic's customer story says that although Gamma considers itself an AI-native company, it no longer felt sharp pressure to aggressively hire AI specialists onto its 16-person team. Co-founder Jon Noronha gave the reason: "One benefit of models like Claude being so good is that we haven't had to build a huge team around AI." He also described where the effort went: "We've been able to focus more on productizing the experience versus training our own models or even fine-tuning them, because there's already so much we can do." Fine-tuning means further training an existing model, and productizing means turning a capability into a usable product.